An astronomy club's image-stacking helper needed shell access, so its author wrote a tool by hand: the name `"bash"`, a description, and a JSON Schema with one string property. A teammate asks whether that gives them Anthropic's built-in version.

It does not. On the Claude API, a custom tool that happens to be named `"bash"` is a user-defined tool without the built-in behavior. The Anthropic-defined bash tool is selected by its `type`, and the whole declaration has two fields:

```json
{"type": "bash_20250124", "name": "bash"}
```

The hand-written schema gets deleted. No `input_schema` is passed, because the schema is built into the model and cannot be modified. Calls then arrive with `{"command": "<string>"}` or `{"restart": true}` as their input. The club's own code still runs each command, and should do so in an isolated environment, since commands are untrusted model output.